Rosa runs an online shop for handmade ceramics, and over two years she has piled up sign-up boxes and discount overlays on her site, all built in Poptin. She wants to know which ones perform and to clear out the rest while working in Claude.

Pop Ups & Forms - Poptin is a plugin in the Claude marketplace that covers this. Poptin makes it, and it does two kinds of work. It analyzes how popups and forms perform, and it changes ones that already exist in Poptin: it can rename, pause, resume, move to another domain, or delete them. Rosa can add it with the "Add to Claude" button on its marketplace page, review performance first, then pause the weaker popups and delete the ones she no longer needs.